Priya teaches high school physics and wants students to adjust a moving artwork and watch what changes. She wonders which values should be adjustable. Anthropic's algorithmic-art skill, in the anthropics/skills repository, has Claude ask, "What qualities of this system can be adjusted?" and gather the answers in a `params` object:

```javascript
let params = {
  seed: 12345,  // Always include seed for reproducibility
  // colors
  // Add parameters that control YOUR algorithm:
  // - Quantities (how many?)
  // - Scales (how big? how fast?)
  // - Probabilities (how likely?)
  // - Ratios (what proportions?)
  // - Angles (what direction?)
  // - Thresholds (when does behavior change?)
};
```

The `seed` entry is always included so results can be reproduced. The other parameters should emerge naturally from the algorithmic philosophy, the manifesto written first. The skill says effective design focuses on the properties the system needs to be tunable rather than on "pattern types".